Olumide manages platform tooling and wants all Claude Code use on company machines to go through one Claude apps gateway. Sign-in already points there, but he wants any session that goes elsewhere to be turned away, and he had started sketching a wrapper script to check for it.

Claude Code has a key for this. Adding `"allowedProviders": ["gateway"]` beside the login keys in `managed-settings.json` refuses sessions that aren't on the gateway named by `forceLoginGatewayUrl`. It requires Claude Code v2.1.285 or later.

```json
{
  "forceLoginMethod": "gateway",
  "forceLoginGatewayUrl": "https://claude-gateway.internal.example.com",
  "parentSettingsBehavior": "merge",
  "allowedProviders": ["gateway"]
}
```

He must leave `allowedProviders` off the gateway host itself, because `claude gateway` refuses to run with it. Once the key is set, Claude Desktop's Cowork and Code tab sessions must also match the list.